NaN in the data is one of the common issues that the scvi-tools data preparation reference of Anthropic's Bio-Research plugin lists for AnnData objects being readied for scvi-tools models. The cause it names is missing values. Two solutions are offered: filter out the missing values, or impute them, meaning fill them in with estimated values.